A procurement analyst compiling notes on how financial companies pick an AI supplier wants to know when one card provider started looking and what settled the choice. Anthropic's case study on Brex answers both questions. Brex, a platform for corporate cards, spend management, banking and travel, began exploring various AI models in 2023. After that exploration it chose Claude, and the study gives two reasons: Claude's technical capabilities, and Anthropic's approach to model development and security. One reason concerns the model and the other concerns the company behind it. The year 2023 marks the start of Brex's exploration, so the analyst should record it that way and not as the date of the decision. Brex went on to deploy Claude in Amazon Bedrock.